**Giving my review agent a "check CI" tool without bloating its frontmatter**

*It takes a pull request number. What's the JSON shape, and how do I hook it up?*

With `ant apply` from the `ant` CLI, define the custom tool in `agents/tools/get_ci_status.json`:

```json
{
  "type": "custom",
  "name": "get_ci_status",
  "description": "Get the CI status of a pull request",
  "input_schema": {
    "type": "object",
    "properties": {
      "pull_request": {
        "type": "integer",
        "description": "Pull request number"
      }
    },
    "required": ["pull_request"]
  }
}
```

`type` marks it as custom, and `input_schema` declares the required integer `pull_request`. Then reference it from the frontmatter of the agent file in `agents/`:

```yaml
tools:
  - ./tools/*.json
```

The path is relative to the agent file, and `ant apply` inserts each matching file's contents at that spot in the list. Keep the file in the `tools/` subdirectory, since a file that would also be read as an agent is refused.